The maintainer of a library catalog tool has been told to swap out the ownerless key it uses for the Claude API. His first instinct is to delete the old key and then sort out a new one, which would leave the tool without a working credential.

On Claude Platform, replacing a legacy workspace key (a key that acts as no one) with a personal or service account key takes four steps, in this order:

1. **Decide the key type.** A personal key suits a tool only you run; a service account key suits a shared or unattended workload.
2. **Create the new key.**
3. **Deploy the new key** wherever the integration reads the old one.
4. **Retire the old key.** Disable it, confirm that requests still succeed, then delete it.

Deletion is permanent, and it comes last.